**Keeping held cross-session messages from expiring in a `claude -p` worker**

Two kinds of held message exist in a non-interactive Claude Code session, and only one of them times out. A message from another session that is waiting because of an explicit `crossSessionInbound` value of `hold` stays put and is released once `accept` takes effect. A message held by the default rule, which compares the two sessions' permission modes, is normally dropped after five minutes. To retain that second kind for the rest of the `claude -p` session's life, give `dialogExpiry` the value `"never"`.